A password generator handed the developer of a bike-rental app the string `blue'kite42` for the company's mail account, and he isn't sure how the apostrophe survives in a config file. His agents run on self-hosted Claude Managed Agents with Docker Compose, and the server needs this SMTP password to send risk detection emails.

On Docker Compose, the password is added to `.env` as `CMA_MAIL__PASSWORD`, wrapped in single quotes. Any single quote inside the password is written as `\'`, so his line becomes:

```text
CMA_MAIL__PASSWORD='blue\'kite42'
```

A password without special characters is simply `CMA_MAIL__PASSWORD='your-password'`.

Two kinds of password can't be used. One ends with a backslash, and the other has a backslash immediately before a single quote. Had the generator produced either, he would need a different password.